Hundreds of terabytes of genomic data, generated on individual cells from tens of thousands of people, were being analysed with the help of AI tools to learn how genetic differences between people functionally cause disease. The stated aims were to match patients with the right therapies and, above all, to find new drug development targets faster. The work belongs to the team of Professor Joseph Powell at Australia's Garvan Institute of Medical Research, who described it in an interview with Anthropic.